An invoice extractor whose schema requires a due date may be handed an invoice that has none. Sending that Claude API request over and over rarely produces a match, and the same goes for inputs the schema has no way to represent, so such requests belong in a log or with a human reviewer. The other thing to rule out is a prompt naming different keys or values than the schema does. Both checks follow a second `stop_reason: "schema_enforcement_failed"` from structured outputs on Claude Opus 5.6 or Claude Sonnet 5.6.